Anthropic's May 30, 2024 announcement of tool use, the feature that lets Claude 3 models interact with external tools and APIs, listed five use cases. They were extracting structured data from unstructured text, converting natural language requests into structured API calls, answering questions by searching databases or using web APIs, automating simple tasks through software APIs, and orchestrating multiple fast Claude subagents for granular tasks.